A production planner wants tomorrow's order backlog pulled from the plant's ERP so Claude can read it. While the access is being set up, she suggests including permission to edit orders too, in case someone wants that one day.

The custom-connector skill in Anthropic's Claude for Manufacturing plugin, found in the claude-plugins-official repository, has a reference file on credentials and failure modes that answers this directly. A connector gets the narrowest scope that does the job. It stays read-only unless a write is genuinely required and has been approved, and the approval has to be for a stated, current need. "Might be useful later" does not qualify. Since the planner only needs to read the backlog today, the file points Claude toward read-only access.